**A stop script that is too abrupt for a chess coach's notes**

A chess-coaching site's agent records each student's weak openings in memory files. The developer's maintenance script ends the Python process outright, and she worries about what happens to a job that is still running.

Her process is an `EnvironmentWorker`, the Python SDK's self-hosted worker for Claude Managed Agents (beta, header `managed-agents-2026-04-01`). Canceling its task, rather than killing the process, lets it stop the in-flight work item and upload changed memory files before it exits. Inside the async function that creates `worker`, with `asyncio`, `contextlib`, and `signal` imported:

```python
task = asyncio.create_task(worker.run())
loop = asyncio.get_running_loop()
for signum in (signal.SIGINT, signal.SIGTERM):
    loop.add_signal_handler(signum, task.cancel)
with contextlib.suppress(asyncio.CancelledError):
    await task
```

Either signal now cancels the task, and `contextlib.suppress` absorbs the `asyncio.CancelledError` raised at `await task`. The maintenance script should send `SIGTERM` or `SIGINT` and let the process finish on its own.